**Advanced file analysis in Chat**

Advanced file analysis in Chat covers how Claude opens certain attachment types in Chat, the simple conversation mode of Claude Desktop on Claude for Government. For types such as Excel and PowerPoint, Claude runs code inside the sandbox, a dedicated local virtual machine. An agency does not need to make Cowork available to get this capability.